# The life of a Smart Report in the compliance activity feed

A Smart Report is an aggregate analysis of how an organization used Claude over a date range. It can cover all of that usage or be narrowed to one or more directory groups, to the values of a directory attribute, or to product surfaces. The Compliance API lists the stages of a report's life at `GET /v1/compliance/activities`, under activity types that begin with `claude_insights_`.

Two kinds of people start reports: organization admins and delegates. A delegate is a member whom the organization has allowed to run reports on a limited scope. Either one triggering a report produces `claude_insights_report_triggered`.

A report can be started from a template. Organization admins manage templates: saving a new one is `claude_insights_report_template_created`, saving changes is `claude_insights_report_template_updated`, and removal is `claude_insights_report_template_deleted`. That removal is permanent, yet every report already started from the template is kept.

After a report exists, an admin or the delegate who ran it can give it a new name (`claude_insights_report_renamed`) or bring it back from the archive to the organization's default report list (`claude_insights_report_unarchived`). The same people can permanently delete an archived report. That step is `claude_insights_report_deleted`: the report's document is removed, and `purge_confirmed` tells you whether the report also left the organization's report list.

To read a few of these stages, name them in the `activity_types[]` filter:

```http
GET /v1/compliance/activities?activity_types[]=claude_insights_report_triggered&activity_types[]=claude_insights_report_deleted
```

The filter also takes plugin types (`claude_plugin_*`) and Claude project types (`claude_project_*`). A request that uses it cannot also use `exclude_activity_types[]`.